**Design note: a long-running repository advisor on a Claude 4.6 or later model**

This agent, built on the Claude API, answers questions about a codebase over very long sessions. It has file tools but should edit only when asked. It cannot rely on prefill, the practice of ending a request with a partial assistant message, because Claude 4.6 and later models and Claude Mythos Preview do not support that on the last assistant turn.

**Default behavior.** The prompt contains this block, which makes research and advice the response to ambiguity:

```text
<do_not_act_before_instructions>
Do not jump into implementation or change files unless clearly instructed to make
changes. When the user's intent is ambiguous, default to providing information, doing
research, and providing recommendations rather than taking action. Only proceed with
edits, modifications, or implementations when the user explicitly requests them.
</do_not_act_before_instructions>
```

**Context and role reminders.** Reminders that an older design placed in a prefilled assistant message now go into the user turn. As the agent grows more complex, the team can consider delivering context through tools, offered or encouraged by a heuristic like turn count, or during context compaction.

**Interrupted answers.** If an incomplete response can be redone with no cost to the user experience, the agent retries the request. Otherwise it sends a user message that quotes the final text: "Your previous response was interrupted and ended with `[previous_response]`. Continue from where you left off."

**Refusals.** The design includes no prefill to head off needless refusals. Claude 4.6 and later models judge refusals much better, and clear prompting in the `user` message should be enough.